After opening a few files in her project, a game developer notices that Claude Code offers a plugin from her studio's marketplace that suits exactly what she is doing. Curious, she asks a teammate how it knew, and whether the colleague who maintains the marketplace can now see what triggered the tip.

What she saw comes from plugin relevance. The marketplace operator adds a `relevance` block to the plugin's entry in `marketplace.json`, and that block lists signals: patterns that Claude Code tests against the session, such as files Claude has read or commands it has run.

The test runs locally, on her own machine, and adds no network traffic. Claude Code does not report which signals matched, or their values, to Anthropic or to the marketplace operator. The maintainer wrote the patterns but receives no report of which one fired in her session.